When a Fable scan needs a fallback, and when auto mode's classifier (the check on the scan's commands) needs one too, the model comes from the `default_opus_model` input. If the input is omitted, the classifier falls back to an Opus model. Workflows that route through a model gateway set it to whatever name the gateway uses for Claude Opus 4.8, which is the fallback model for the Claude Security Plugin's GitHub Action on a cloud provider.